**Post-mortem: tool calls that rendered as text in a claude-api eval report**

**Context.** A team evaluated a Claude agent that calls tools, using the `/claude-api build-eval` workflow of the claude-api skill. They built the report with the skill's usual command, which picks the full viewer `build-report.mjs` when it exists under `shared/evals/report` in the skill's base directory and otherwise uses `build-report-lite.mjs`:

```bash
R="<base directory>/shared/evals/report"
B="$R/build-report.mjs"; [ -f "$B" ] || B="$R/build-report-lite.mjs"
node "$B" .claude/hillclimb/<flow>/
```

The full builder was present, so the report had a Transcripts tab.

**What was observed.** In the first transcript opened, an assistant bubble contained the literal text `{"type": "tool_use", ...}`. In another, some turns were absent.

**What was expected.** A well-formed transcript in the full viewer has separate parts. The system prompt is a card that collapses. User turns and assistant turns get distinct bubbles. Tool calls and tool results each appear on cards of their own.

**Cause.** The runner's trace writer, the code that saves each conversation, was emitting the wrong format. Literal JSON in a text bubble and missing turns are two signs of this fault; a transcript displayed as one giant blob is the third.

**Resolution.** The team corrected the trace writer and used the trace lint, which checks traces without rendering a report:

```
build-report.mjs <flow> --check
```

They then ran the builder again to regenerate `report.html`.

**Related practice.** Other render faults follow the same pattern of fixing upstream and rebuilding. For those, the correction goes into `_state.json` or into the `grade` output of the runner, followed by another run of the report builder.